BIS, part of the Commerce Department, has a news page at `https://www.bis.gov/news-updates` that the reg-feed-watcher source catalog describes as HTML only. The catalog, which belongs to Anthropic's claude-for-legal regulatory-legal plugin, says to use the Federal Register API for BIS rule-level events. It also covers HHS OCR (`https://www.hhs.gov/ocr/newsroom/`), which is included in the HHS-wide RSS feed but has no OCR-specific feed of its own.